**Q: I call `query()` with no `canUseTool` callback. I assumed auto-denied tool calls are invisible in the stream. Am I right?**

That assumption predates version 0.3.223 of the Claude Agent SDK for TypeScript. That release made bare headless sessions emit `system/permission_denied` stream events when a tool call is auto-denied. "Bare headless" covers two setups: running with `-p`, and calling the SDK's `query()` without `canUseTool`.

Your setup is the second one, so on 0.3.223 or later you can watch the stream for `system/permission_denied` events. Logging them gives you a record of the tool calls that were denied automatically during an unattended run.